**Q: One of Claude's answers got a 4 from the grader in my prompt eval. Does a 4 mean the answer was wrong?**

On the typical 1-10 scale, a 4 means that there is definitely room for improvement, and the label "poor or incorrect" belongs to a score of 1. A grader is the stage of a prompt evaluation workflow that scores the quality of Claude's responses. The Claude Academy course on Claude with Amazon Bedrock describes three points on its scale:

- 10 is a perfect answer with no room for improvement.
- 4 means there is definitely room for improvement.
- 1 is a poor or incorrect response.

In the course example, the response to "How do I make oatmeal?" scored 4, while the response to "What's 2+2?" scored 10.